Covering a whole process tree with the same restrictions calls for enforcement by the operating system. On Linux, bubblewrap supplies containerization along with network namespace isolation. On macOS, the job falls to `sandbox-exec`, driven by dynamically generated Seatbelt profiles. These are the two mechanisms that Anthropic Sandbox Runtime, the `srt` sandboxing tool, uses on those platforms to limit filesystem and network access.